Choosing the best integration path for a given use case and tech stack is the onboarding task that the Checkout.com listing in the Claude marketplace addresses under the heading "GET ONBOARDING GUIDANCE". The listing tells users to ask their AI agent for this help and names the tool the agent should use. It is the Guide tool of the Checkout.com MCP, listed among the plugin's tools as `developer-documentation___guide`.